Coverage of 170+ jurisdictions is what one legal-data plugin advertises in the Claude marketplace. Across those jurisdictions, its listing names six kinds of material and indicates there are others: legislative history, enforcement actions, regulatory guidance, case law, regulations and legislation. All of it is reached through a Model Context Protocol (MCP) server called the Lawstronaut MCP, which the Lawstronaut plugin connects to Claude.